Three boundaries organize how code paths are sorted in the Claude Security plugin's attack-surface-analysis skill. They are authentication (the point where a peer's identity is established), interaction (action by the victim), and protocol state (a transition that should precede a message type). When a path can be reached before one of them, it is labeled "early" against it. This three-way classification of every path is part of stage 2, the Early Reachability Audit.